**Who wrote it decides where it goes**

Two updates arrive while Claude is in a tool loop on the Claude API: the application's working branch has changed, and the user has typed "use the staging database." The branch comes from the operator, so it can travel in a system message. The typed sentence should not, since Claude Sonnet 5.5 and Claude Haiku 5.5 can treat a user's words in a system message after tool results as a prompt injection and ignore them. Before sending the user message that returns the results, append the sentence to it as a text block following the final `tool_result`.